**Connecting, controlling and automating 1,000+ apps from Claude**

Someone browsing the Claude marketplace for a way to reach more than a thousand apps will find an entry tagged "Connect, control, and automate 1,000+ apps with IFTTT". That entry belongs to IFTTT. Its address is claude.com/marketplace/plugins/ifttt, and "Add to Claude" is the link on that page for adding the integration.